**Q: When the clinical-trial-protocol skill works out a sample size, does that cover my secondary endpoints too?**

No. In Anthropic's clinical-trial-protocol skill (in the anthropics/life-sciences repository, Step 4 on operations and statistics), Section 9.2 of the generated protocol states that the sample size is powered for the primary efficacy endpoint only. The protocol also acknowledges that the study is not formally powered for multiple comparisons across all secondary endpoints.

The paragraph on secondary endpoints has placeholders for whether their effect sizes are expected to be greater, similar or lower, and whether power to detect clinically meaningful differences may be sufficient or insufficient. If power is limited, the secondary endpoint analyses may be considered exploratory and hypothesis-generating.